**Q: I found what looks like a bug in Claude for Foundation Models. Where do I report it, and will anyone look?**

Open an issue on the anthropics/ClaudeForFoundationModels repository. That is the channel for both bug reports and feedback about this Swift package, which lets apps use Claude through Apple's Foundation Models framework and is in beta for the OS 27 releases.

Issues are triaged and addressed on a best-effort basis. The same best-effort standard applies to maintenance of the package overall, which is provided as is. Send a report and not a code change, because the project does not accept external contributions even though it welcomes issues.